Whether a project is written in Go, Ruby, PHP, Java, C#, TypeScript or Python, or calls the Claude API directly with cURL, Claude can load reference material suited to it. Those eight options are documented for the Messages API and equally for Claude Managed Agents (beta), so a Ruby team gets coverage on either surface. The Agent Skill that carries this per-language documentation is `claude-api`.